**Q: Our app lets users pick among several Claude models, and I'd rather not hardcode which of them can summarize a conversation on request. Is there a way to ask the API?**

Yes, the Models API reports it. The feature you mean is on-demand compaction, a Claude API beta in which a request with `compaction: {"type": "summarize"}` returns a signed summary block. Call the Models API with the `compact-2026-09-04` beta header and read the model's `capabilities.compaction` field. In the C# and Go SDKs the field is spelled `Capabilities.Compaction`.

Model support is a requirement of every compaction request, so run this lookup before you send one. The header is the same one that the compaction request itself carries.